**Migration checklist time: Messages API code with images, going from the Claude API to the Google managed Claude offering. What changes, and do I lose any models?**

You lose no models. Claude Models on Google Cloud (Google managed) supports vision in the Messages API for all models. Two things change:

- **How images are supplied.** Base64 is the only accepted source. Any `image` content block that uses a URL or a Files API `file_id` on the Claude API must be rewritten to embed base64-encoded data in the request body.
- **How large a request can be.** The request size limit is lower than the Claude API's, so a request that fits today may not fit after the move.

Test your largest multi-image requests first, especially the ones that used links or file IDs, since their image data now travels inside the request.